A weather briefing service for sailors sends Claude five fixed system blocks of forecasting guidance, then a sixth block with the current time and the sailor's question. Its developer marked the sixth block for reuse. Every call is billed as storing new content, and none ever reads anything back.

This is a common prompt caching mistake. The `cache_control` marker writes one entry, a hash of everything through the marked block, so the timestamp is part of that hash. The next request has a new time and a new hash. The system then checks blocks 5, 4, 3, 2 and 1 for a match, but no request ever wrote an entry at those positions. Each call pays for a fresh cache write.

Shift `cache_control` from block 6 to block 5, the last block that is the same every time. Subsequent requests then read the cached guidance.